`roles/claude.user` (Claude User) is the middle predefined IAM role on Claude Models on Google Cloud (Anthropic managed). It starts with the whole of `roles/claude.viewer`, meaning the `get` and `list` permissions on workspace resources, and adds every remaining permission on workspace resources. Among the additions are `messages.create`, `messages.countTokens` and `environments.processWork`.